**Q: We have reviews on both Google and Yelp. I figured the review-reputation skill in Anthropic's Small Business plugin would combine them into one overall star rating for me. Does it?**

It is designed not to. The skill tells Claude never to total a rating average across review sources when counting. Its reasoning is that Google's average and Yelp's average are different numbers about different populations, so merging them produces a figure that matches neither site. The skill also points to a practical risk: an owner who repeats a blended figure to a customer will be wrong. Under the review-reputation skill's rule, a Google average and a Yelp average are never merged into one number.